Amara is a graduate student who uses Claude to tidy folders of experiment data. She once lost files to a forceful delete and wants an alert before that happens again. She knows what she wants in plain English but has never written a regular expression.

The Hookify plugin in the Claude marketplace creates rules from natural language. She passes her instruction to the `/hookify` command as an ordinary sentence:

```
/hookify Warn me when I use rm -rf commands
```

A front-end colleague who dislikes stray logging could do the same with a different instruction:

```
/hookify Don't use console.log in TypeScript files
```

In both cases the text after `/hookify` is the instruction, and Hookify creates a rule from it. Hookify rules are the plugin's guardrails, which warn about or block unwanted behaviors.